What a program already holds determines the form of an upload in the Anthropic Python SDK. Raw bytes go in a three-part tuple of filename, content and content type. A path goes in as a `PathLike`, whose contents the async client reads asynchronously on its own. An open binary stream goes in as a `BinaryIO` file-like object. Sync and async clients share the exact same interface, and each form is passed as `file` to `client.files.upload()`.

```python
from pathlib import Path
from anthropic import Anthropic

client = Anthropic()

# Bytes
client.files.upload(file=("file.txt", b"my bytes", "text/plain"))

# Path
client.files.upload(file=Path("/path/to/file"))
```